**Briefing: HubSpot as a Claude Platform customer**

*The company.* HubSpot is an agentic customer platform that helps marketing, sales and customer service teams drive growth. Its customers number in the hundreds of thousands worldwide and range from startups to enterprise organizations. The Claude Platform case study titled "HubSpot reclaims time for creativity with Claude" classifies it as a large software company in North America.

*Where Claude is used.* Three groups are described. Engineering does development work with Claude Code, which it connects to HubSpot's infrastructure through the Model Context Protocol (MCP). Marketing relies on Claude projects and artifacts to centralize campaign context and produce content faster. Customer success managers (CSMs) turn to Claude when preparing for customer conversations and when generating personalized follow-ups.

*Headline numbers.* HubSpot reported two main figures:

- Productivity rose by up to 40% across web development and content creation workflows, a gain that marketing credited in part to Claude.
- Complex technical troubleshooting fell from 3-5 days to under an hour when CSMs used Claude for direct troubleshooting of customer escalation workflows.

*Other reported results.* According to the case study, HubSpot built hundreds of Claude projects across teams to centralize context and best practices. Developer onboarding accelerated, so new engineers shipped to production faster. Customer success conversations also moved from being product-focused to being focused on business outcomes.

*Caveat.* The statistics rest on HubSpot's own internal analysis of select implementations within specific departments through 2025. They are illustrative only, and results vary by configuration, usage and context.